Claude Tag, when asked in a channel thread to fix a reported bug, answers first with a checklist. Claude updates that checklist as the work moves along, which lets anyone on the team check in and see its progress without asking. When the work is finished, Claude posts a message in the thread.